**I'm new to this and just want quick test runs. How did the Claude Cookbook examples keep the research agent from searching over and over?**

They asked for it in plain words. The Python examples in the Claude Cookbook recipe "The one-liner research agent" (September 12, 2025, Claude Agent SDK) put the limit in the prompt passed to the recipe's `send_query()` helper:

```python
from research_agent.agent import send_query

result = await send_query("What is the Claude Code SDK? Only do one websearch and be concise")
```

The phrase "Only do one websearch and be concise" was also attached to the question "What is Anthropic?". In both of those runs, the activity log showed a single call to WebSearch, the built-in web search tool. The limit in these examples was an instruction in the prompt text, and no argument to `send_query()` was involved.